**Code review: adding chat input to a Python async tool agent**

*Context: the change extends Anthropic's reference Python loop for async tools on the Claude Messages API, where slow calls get a `"running"` `tool_result` first and a final one later. It adds follow-up user messages and progress updates.*

**Comment 1, on where user text is stored.** The patch appends the user's text directly to the last entry in `messages`. The original program sends a single user message, at the start:

```python
messages: list[MessageParam] = [{"role": "user", "content": "Run the tests of the api package and tell me what failed."}]
```

After that, `add_results`, the function that adds tool results to `messages`, assumes the last message holds nothing except results, and it rebuilds that message. Please keep the user's text in separate storage. Let `add_results` assemble every `user` message, with tool results first and the text after them.

**Comment 2, on waiting.** New input is only read once a running call finishes. The loop waits in two places: while it holds a `wait` call unanswered, and after Claude has ended its turn with a call still running. A message from the user should end the wait in both.

**Comment 3, on classifying results.** The patch tests `status == "running"` to detect a progress update. A call's first running result has that same status, so the test matches both kinds. `add_results` needs a different signal.

**Comment 4, on ordering.** The choice to skip an update is made before `add_response`, the function that stores Claude's response. During a held wait call that response hasn't been stored, which means `last_results` (the results in the last message, keyed by `tool_use` id) still reflects the earlier state. Move the skip decision so that it comes after `add_response`.